**Q: `thread.parse(...)` is what Python and TypeScript use. How do the other Claude SDKs get parsed structured output from a message thread?**

Each has its own route. In all of them, you give the output format when you create the helper for message threads (Claude API beta `message-threads-2026-08-12`, server-held conversations), because later turns can't change it.

- C#: create the helper with `client.Beta.Messages.Thread<T>(...)`.
- Java: create the helper with `thread(...)` and `outputConfig(MyClass.class)`.
- Go: `Send` unmarshals into the struct that `Params.OutputConfig.Format.Schema` points to.
- PHP: `send()` sets `parsed` on the text blocks when `outputConfig` names a model class.
- Ruby: pass `output_config: {format: MyModel}` to `thread(...)`, then read `reply.parsed_output`.

`T`, `MyClass` and `MyModel` stand for your own type that describes the output.